**My backend needs new ID tokens for a user long after they've closed the browser. With Sign in with Claude, what has to happen at login for that to work?**

The user has to approve offline access, the permission that lets your app keep its access. When they do, Anthropic records a sign-in connection, which is a lasting link between your app and that user's Claude account. From then on your app can get new ID tokens without sending the person through another sign-in.

If the sign-in doesn't include offline access, no connection is made, so that lasting link doesn't exist. Signing in with Claude is a Beta Service, and its endpoints, parameters and behavior can change during the beta.